**Isn't the text watermark applied to everything Claude generates, no matter what I put in the request? I'm on the OpenAI SDK.**

You can't assume that. In the OpenAI SDK compatibility layer for the Claude API, two sampling parameters can affect it. Depending on the model, a request that sets `temperature` or `top_p` to something other than the Claude API's default may produce text that doesn't carry the text watermark.

An application that relies on the watermark should leave both parameters out of the request. Omitting them also avoids a separate problem on Claude 4.7 and later models and Claude Mythos Preview, where a `temperature` below 1 or a `top_p` other than `0.99` returns a 400 error.